**Progress updates in the Claude API: supported models**

Progress updates are short notes that Claude writes before a tool call. In the Claude API they arrive as `thinking` content blocks on nine models: `claude-fable-5-2`, `claude-mythos-5-2`, `claude-fable-5-1`, `claude-mythos-5-1`, `claude-fable-5`, `claude-opus-5-6`, `claude-opus-5-5`, `claude-sonnet-5-6` and `claude-sonnet-5-5`. The feature is in beta. Any Claude model outside that list writes the same kind of note as a `text` block.